**Q: I uninstalled a few Claude Code plugins, and I think the plugins they pulled in automatically are still hanging around. Is there a cleanup command, and will it wipe things I added on purpose?**

Run `claude plugin prune` from your shell, outside a Claude Code session. It removes auto-installed dependencies, meaning plugins that were installed automatically as dependencies, once no installed plugin needs them anymore.

```bash
claude plugin prune [options]
```

Plugins that you installed yourself are safe, because the command never removes one of those. If you are used to package managers, the alias `autoremove` does the same job, so `claude plugin autoremove` and `claude plugin prune` are interchangeable. Add `--dry-run` first if you want to see the list before anything is removed.